Three metrics make up **Rate Limit - Input Tokens**, and two make up **Rate Limit - Output Tokens**, the rate limit charts on the Claude Console Usage page. For a given Claude API rate limit, such as one model's, the input chart shows the hourly maximum uncached input tokens per minute, the current input tokens per minute limit, and the cache rate, meaning the percentage of input tokens read from the cache. The output chart shows the hourly maximum output tokens per minute and the current output tokens per minute limit.